Running the build and tests before a review starts is the job of build-validator, and a team may also have custom agents written for its own project. Both are listed as good pairings in the README of the `pr-review-toolkit` plugin, found in Anthropic's `claude-plugins-official` repository. PR Review Toolkit's six review agents can be used alongside either of them.